**One string variable across a tool call's lifetime**

Follow a single variable, `input_json`, through a streamed Claude tool call. It is created as `""` when a `content_block_start` event announces a block of `type: "tool_use"`. It grows by `event.delta.partial_json` whenever a `content_block_delta` of `type: "input_json_delta"` comes in. It is parsed on `content_block_stop`, inside error handling, because fine-grained tool streaming can leave it holding invalid JSON. These three steps are called the accumulation contract, and standard tool-use streaming on the Claude API follows them too.